**Workspaces** is one of four sidebar items, alongside **Home**, **API keys**, and **Quickstart**, that the Claude Platform on AWS service page in the AWS Console shows after organization setup. At that stage the AWS Console also prompts you to create a workspace. The **Workspaces** item is where you find the workspace ID, which is `wrkspc_` followed by an alphanumeric identifier. The ID is available in the Claude Console as well.